A custom meeting UI should wait until joining and starting meetings works reliably with the default/full UI. Even earlier, a developer should make sure the project really embeds Zoom's Meeting SDK in Unreal rather than relying only on a REST `join_url`. Web, React Native and Electron are wrapper platforms, and they call for additional runtime and bridge checks. These points form the first step, confirming the integration surface, of the Zoom plugin's Meeting SDK Unreal 5-Minute Preflight Runbook in Anthropic's knowledge-work-plugins repository.